**Bringing forward the deadline for Claude Desktop updates**

To have a downloaded update installed within, say, 24 hours instead of the standard 72, an administrator of a third-party (3P) Claude Desktop deployment can reduce the deadline for the forced restart. Any number of hours from 1 through 72 works; 96 would be rejected for exceeding the maximum. The number marks when enforcement begins and does not hold updates back until then, since most install earlier. The key that sets it is `autoUpdaterEnforcementHours`.